**Q: Hi! Filling in the model entry for `claude-opus-5` in our internal registry. What limits do I record, and is there a setting people should know about?**

Record a 1M token context window and 128k max output tokens. The 1M figure is both the default and the maximum for Claude Opus 5, so one value covers both columns. The model was released on July 24, 2026, and Anthropic described it as a step-change improvement over Claude Opus 4.8.

The setting to list is effort, which Anthropic named the primary control for steering Claude Opus 5. The model supports all five levels: `low`, `medium`, `high`, `xhigh` and `max`. The `max` level is intended for capability-critical work. Note one restriction: on Claude Opus 5, thinking can be disabled only at effort `high` or below.